`mcp-tunnel/` is the deployment directory for a Docker Compose install of MCP tunnels on Claude Platform (research preview), and it is also the working directory for upgrades. Both tunnel token rotation and server certificate renewal are run from inside it. Change into it first, as in this renewal on a host with programmatic access:

```bash
cd mcp-tunnel
docker compose run --rm setup renew-cert --output=dir:/data
```